# Code review: Enterprise-Managed Authorization in an MCP client

This review covers a change that adds the Enterprise-Managed Authorization extension of the Model Context Protocol (MCP) to a client whose users sign in over SAML. In this extension, the client asks the organization's identity provider (IdP) for an ID-JAG (Identity Assertion JWT Authorization Grant) and exchanges it for an MCP access token.

**Blocking: the capability is missing.** The change sends requests with an empty `extensions` object:

```json
"_meta": {
  "io.modelcontextprotocol/clientCapabilities": {
    "extensions": {}
  }
}
```

A supporting client must name the extension in its per-request capabilities under `params._meta`:

```json
"_meta": {
  "io.modelcontextprotocol/clientCapabilities": {
    "extensions": {
      "io.modelcontextprotocol/enterprise-managed-authorization": {}
    }
  }
}
```

**Blocking: administrators cannot set the IdP endpoints.** The change asks every employee to type them into a personal preferences screen and gives administrators no control. Administrators must be able to configure the enterprise IdP's endpoints, and the typical place is organization-level settings rather than per-user ones.

**Blocking: a scope error crashes the session.** The handler assumes the scopes of standard MCP authorization. An enterprise IdP may restrict scopes differently, so the client has to respect the scopes its token carries and deal with scope errors gracefully.

**Approved: a Refresh Token as the subject.** Ordinarily the ID-JAG request carries the Identity Assertion saved at login (an OpenID ID Token or a SAML assertion) in `subject_token`, with its type in `subject_token_type`. This change exchanges the SAML assertion for a Refresh Token and sends that instead, which is an option open to SAML clients.